**Q: I've written plenty of marketing plans, and I'm curious how the sample brief from the content-strategy skill in Anthropic's Small Business plugin is laid out. What are its parts?**

The example brief, written for a sample vintage clothing boutique, has six headings. An Executive Summary opens it. "Push hard (next 30 days)" names the products to feature, "Hold steady" covers a solid performer, and "Reposition / pause" handles slow or declining categories. "Seasonal opportunity" plans for the shop's slow and peak months, and "Recommended offers" lists promotions such as a bundle and a flash sale. After the brief, the example closes with "Next steps", which covers owner approval and the handoff to the `social-content-engine` skill.